A platform administrator at a logistics firm is reviewing an agent before it goes to the support team. It was built with the Claude Agent SDK, and its job is to look through a codebase and answer questions. She is uneasy that the only thing holding it back is a sentence in the prompt asking it not to change anything.

Permissions are the Agent SDK feature for this. The SDK gives the application programmatic control over tools and permissions, and when you need tighter control over what an agent can do, you lock down its tool access with permissions. A tool is an action Claude can request, such as `Read`, `Edit` or `Bash`.

She should also check the `allowed_tools` option (`allowedTools` in TypeScript): tools listed there are auto-approved and run without prompting, so that list deserves a careful read.